A travel-booking agent starts with flight search abilities only, and the team wants to hand it payment and seat-selection abilities partway through the chat, once a traveller picks a flight. They are deploying Claude Mythos 5.2 on Amazon Bedrock.

The matching feature is mid-conversation tool changes, which alter the tools available during an ongoing conversation. Anthropic's docs do not list Claude Mythos 5.2 or Claude Fable 5.2 on Bedrock for it. The same is true of a second feature, fallback credit: neither model is listed for it on Bedrock.

Neither feature should be counted on for these models there. The team should design the Bedrock version so that it depends on neither, for example by defining all the booking tools from the first request, and leave fallback credit out of its plans.